A procurement officer is drafting a memo on AI tools for her department. Her director wants each item labeled accurately: which one is fully released, and which are at an earlier stage?

Anthropic's announcement "Claude for Government is now generally available" supplies both labels. It said that Claude for Government had reached general availability. It also said that Claude Code CLI and Claude for Microsoft 365 were available in early access. The memo should therefore separate the three items into two groups as of that announcement, with Claude for Government as generally available and the other two as early access. For next steps, the Claude Resources page lists "Best Practices for Government: Expanding Claude Across Your Department," aimed at those who can access Claude through their cloud provider and want to bring it to their teams.